A full-stack engineer has a bug fix, a small feature and a refactor waiting, and she loses time sitting idle while her AI assistant finishes one job before she can start the next.

Developers at Ramp, the financial operations company, avoid that wait by running multiple Claude Code sessions at the same time on the same codebase, with each session handling a different task. Anthropic's customer story calls these parallel development workflows and says the parallel processing eliminates wait time and significantly increases throughput. Applied to the engineer's day, the Ramp pattern would mean one Claude Code session on the bug fix, a second on the feature and a third on the refactor, all working in the same codebase simultaneously rather than in sequence.